# Code review: a web research agent with a writable standards store

**Context:** this Python change starts Claude Managed Agents sessions for an agent that fetches web pages. It attaches a memory store (beta; text documents that persist across sessions) holding the team's report standards, which many sessions share.

```python
session = client.beta.sessions.create(
    agent=agent.id,
    environment_id=environment.id,
    resources=[
        {"type": "memory_store", "memory_store_id": standards.id},
    ],
)
```

**Blocking: the store is writable.** With no `access` value, the store attaches as `read_write`. Fetched web content is untrusted input, as are user-supplied prompts and third-party tool output. A successful prompt injection could get malicious text written into the standards, and later sessions would read it as trusted memory.

**Requested change.** The agent never needs to edit standards, so attach them as `read_only`, the right mode for reference material and shared lookups. Give the session a separate store for its own notes:

```python
session = client.beta.sessions.create(
    agent=agent.id,
    environment_id=environment.id,
    resources=[
        {
            "type": "memory_store",
            "memory_store_id": standards.id,
            "access": "read_only",
        },
        {
            "type": "memory_store",
            "memory_store_id": notes.id,
            "access": "read_write",
            "instructions": "Working notes. Check before starting any task.",
        },
    ],
)
```

**Why this works.** For mounted stores, `access` is applied by the filesystem, so the `read_only` mount rejects writes. Splitting one shared read-only store from each session's own read-write store is a common pattern when parts of memory need different access rules.

**Remaining exposure.** The notes store is still writable, so the injection risk applies to it. Writes there produce memory versions (immutable change records) attributed to the session, which gives an audit trail.